Jonas, a video editor, is taking away the sandbox's view of his Windows user folder. One of the paths it had recorded is on a drive that is unplugged today, and he worries the cleanup will stall.

In Anthropic Sandbox Runtime (srt), where Windows support is in alpha, removing the profile read grant takes the sandbox group's entry off every recorded path. A recorded path on a volume that cannot be reached, with nothing recorded that could find it when the volume returns, does not hold the removal open. It comes back in `deferred`, which Jonas can see with:

```
srt-win profile forget --json
```

The caveat is that a deferred path is no longer recorded and may still carry the entry if the volume returns, so the `deferred` list tells him which paths to look at later.